Every Friday, Tomás records how each project on his game studio's plan is going. This week the multiplayer lobby is stuck waiting on another team, a tutorial redesign may miss its date, and a cosmetic shop has been dropped. He needs consistent labels for all three.

For status updates, the roadmap-update skill in Anthropic's Product Management plugin offers six options: not started, in progress, at risk, blocked, completed and cut. The lobby fits "blocked", the tutorial fits "at risk", and the shop fits "cut". Two of these labels bring an extra question. For any item marked "at risk" or "blocked", the skill tells Claude to ask for the blocker and the mitigation plan, so Tomás should be ready to say what is in the way of the lobby and the tutorial, and what the studio intends to do about each.